**Who calls the API when I click "allow" in the browser viewer?**

*With `ant beta:sessions connect --web` I can steer a Claude Managed Agents session from a web page. That must mean the CLI hands my credentials to the page so it can call Anthropic's API, right?*

No. Your credentials never leave the `ant` CLI. The session viewer page sends its requests to one place only: the local `ant` process, which serves the viewer from `127.0.0.1`. That process is the one that makes the API requests. When you send a message, interrupt the agent, or allow or deny a tool call in the browser, the request goes from the page to `ant`, and from `ant` to the API.